# Design Note: Planning Verification for a Claude Video Agent

**Context.** We are designing an agent on the Claude API that creates videos. This note records why verification belongs in the design from the start.

**Guiding question.** For each action the agent takes, we ask, "How will Claude know if this action worked?" The question holds for agents that handle files, APIs or user interfaces, and the answer is always some combination of tools and instructions that lets Claude observe its results. The practice is known as environment inspection.

**Scope of the agent.** Claude generates the video content with tools like FFmpeg. Two further duties sit beside generation: confirming that audio dialogue is placed correctly, and confirming that visual elements appear as expected. An agent that only renders a file has done one of its three jobs.

**Where the instructions live.** We will put the inspection guidance in the system prompt, the standing instructions sent to Claude with the task and tools. System prompts can steer Claude to inspect its environment, and this matters especially for complex tasks such as video generation.

**Expected gains.**

| Benefit | What it means for this agent |
|---|---|
| Better progress tracking | Claude can gauge how close the video is to complete |
| Error handling | An unexpected result, such as misplaced dialogue, can be detected and corrected |
| Quality assurance | The output can be verified before the task counts as complete |
| Adaptive behavior | Claude can change its approach based on what it observes |

**Decision.** Every generation step in the design is paired with a way for Claude to observe what that step produced.